**Updating beta plugin code after type names changed (C#)**

Beta plugin code in C# that refers to type names from before 2026-12-14 has three kinds of change to absorb. First, spelling followed each language's form of SHA, GitLab and CLI, affecting the plugin marketplace fields `last_sync_read_sha` and `commit_sha`, `sha` on the beta Managed Agents commit checkout, the gitlab marketplace source and the cli component type. Second, shared named types replaced nested plugin types. Third, error and details types moved out of the beta namespace without their Beta prefix for `unsupported_charset`, `skill_name_taken`, `scan_pending`, `scan_failed`, `registration_pending` and `plugin_name_taken`. The release responsible was Anthropic C# SDK 13.21.0.